A sailmaker's small software team wants to run Claude agents for pattern layout with the server, database, and sandboxes on machines of its own. The lead developer has clicked through her account looking for a switch that enables this and found none.

What she wants is self-hosted Claude Managed Agents, in which you run the server, its database, and the sandboxes, and programs called workers execute the agent's shell and file tools. Access is granted on request, and the way to ask is to contact your Anthropic account team.

Access belongs to a Claude Console organization. If the company already has an organization with access and she is a member of it, she signs in to the Claude Console at https://platform.claude.com and switches to that organization. If none of her organizations has access yet, the account team is the next step.